**Q: I'm new to this and handle the customer side at a small agency. Which parts of the Lindo AI extension for Claude would I actually use for looking after our clients?**

Five of the extension's ten tools are meant for that work. For managing clients, the Lindo AI extension for Claude offers `create_client` and `list_clients`. Assigning websites is handled by `assign_website`, magic login links come from `generate_magic_link`, and credits are allocated with `allocate_credits`. Lindo AI is a website builder platform for agencies, and its listing in the Claude marketplace says these tasks can be done without leaving the Claude conversation.